The `/brand-voice:enforce-voice` command in Tribe AI's Brand Voice plugin gives Claude a specific warning to deliver when no working folder is selected. It begins: "You don't have a working folder selected. Without one, I can't load saved guidelines from a previous session, and any guidelines generated in this conversation won't be saved for future sessions either." The message then asks the user to select a working folder and re-run the command, or to say so if they would rather proceed anyway, in which case the guidelines will only be usable in the current session.